**Is `NODE_TLS_REJECT_UNAUTHORIZED=0` the standard way to get the MCP Inspector past a private-CA certificate?**

It is not the preferred one. Use `NODE_EXTRA_CA_CERTS`, which names a PEM file of extra CA certificates, or of the self-signed certificate itself. Node trusts these on top of its bundled certificates and reads the file once at startup, so restart the MCP Inspector after changing it.

```bash
NODE_EXTRA_CA_CERTS=./private-ca.pem mcp-inspector --web
```

`NODE_TLS_REJECT_UNAUTHORIZED=0` is far broader. It switches off certificate verification for every TLS connection that the process makes, including those to OAuth servers, so keep it to local development only. Both variables belong to Node, not to the Inspector, and they apply because all Inspector clients connect from Node.